Priya maintains a coding agent for a small software team and wants it to stop sitting idle whenever a build is running. She has heard that Anthropic shipped something for this and asks whether it is ready for an application that calls Claude directly, or only offered as a preview.

The feature is called async tools, and Anthropic launched it on December 9, 2026. It was generally available in the Messages API from that date, which covers Priya's direct calls. Async tools were also available in Claude Managed Agents, though that product was in public beta at the time. With async tools, waiting for one tool no longer holds up the rest of the task, so Claude can keep working while a build or test run finishes.